Repeating the same logging line at every call site is avoidable in the beta Anthropic Rust SDK, because custom code can be attached once to the client and run around each Claude API request. That code is an async closure that receives `request` and `next`, gets the response, and hands it back wrapped in `Ok`:

```rust
let log = middleware::from_fn(async |request, next| {
    let response = next.run(request).await?;
    println!("{}", response.status());
    Ok(response)
});
let client = ClientBuilder::from_env().middleware(log).build()?;
```

This mechanism is called middleware: `middleware::from_fn()` creates it and the builder's `middleware()` installs it.